**Measuring a Claude Code plugin with `claude plugin eval`**

A developer who edits a plugin faces a practical question before release: did the edit help or hurt? The `claude plugin eval` command is meant to answer it. The claude.com changelog entry that announced the command gives its purpose as letting developers tell whether a change made a plugin better or worse before they ship it.

The command takes a plugin's eval suite, meaning the set of evaluation cases that belongs to that plugin, and runs it against Claude Code. The results have two stated properties. They are scored, so the outcome is expressed in numbers. They are also reproducible, which matters when a run before a change is set beside a run after it. The output comes in two formats, JSON and an HTML report.

The changelog illustrates the command with an image of a terminal running it. In that example, a single case is scored twice, once with the plugin and once without it. The case scores 1.00 with the plugin and 0.33 without. Those figures belong to the one illustrated case and are not a general measure of how much plugins improve results. What the example shows is the shape of the comparison: the same case appears with a score under each condition, so the two numbers can be read side by side.